Tomás moved from the support desk to customer success last month. Colleagues say "account", "deal" and "opportunity" all day, and he isn't sure which word to use when he asks Claude Tag for information in Slack.

For pulling deal and account state with Claude Tag, the two terms are distinct. A deal is a sales prospect tracked in a CRM like Salesforce or HubSpot, and "opportunity" is another name for the same thing. An account is a customer record. When Tomás wants to know where one customer stands, he names the account, and Claude replies with last activity, open items and the owner of the next step. When he wants to know which prospects have stopped moving, he asks about deals at a given stage. Both kinds of record come through the channel's Go-to-market connection, which is required.